A release coordinator sees a failed pipeline labeled only `load_error_rate_exceeded` and tells the team that speed is fine and errors are the sole problem. A developer points out that the same run was also far too slow.

When an MCP Inspector load run breaches a threshold (a limit such as `--load-max-error-rate` or `--load-max-p99`), the full summary prints first, and the run then exits `10` with an error envelope on stderr. If several thresholds are breached, the envelope's message lists them all, while its `code` names only the first in a fixed order: error rate, p50, p95, p99, throughput. A run that breaches both the error rate and p99 therefore reports `load_error_rate_exceeded`, not `load_p99_exceeded`. To see every breach, the coordinator should read the message on stderr along with the code.